Keiko is a backend engineer asked to bring her company's fleet-maintenance product into Claude. She has never built a plugin, the package people add to Claude, or an MCP server, the service that lets Claude reach a product or data. She would like Claude to work through it with her.

Anthropic publishes two plugins for Claude Code, its command-line coding tool, for this purpose. The skills in `plugin-dev` walk Claude through building a plugin with the developer, and the skills in `mcp-server-dev` do the same for an MCP server.

Both are in the `anthropics/claude-plugins-official` GitHub repository, under `plugins/plugin-dev` and `plugins/mcp-server-dev`. Keiko's plugin has to reach maintenance records, so she has a use for each: one for the plugin and one for the server it references.